As a stopgap, a surveying firm's developer copies his agent's instruction bundles for formatting boundary reports onto the company server by hand. The agent's tools run there, and the bundles weren't arriving by themselves.

Those bundles are skills in Claude Managed Agents. Anthropic stores an agent's skills, and in a `cloud` environment they download automatically. In a `self_hosted` environment the worker side fetches them: `EnvironmentWorker` or `AgentToolContext` downloads them into `{workdir}/skills/`, a folder under the working directory.

The fetch needs both `client` and `session_id`, so those are the two things to check when skills are absent. Once both are supplied, the manual copying can stop, and he can confirm the result by listing `{workdir}/skills/` during a session. `EnvironmentWorker` ships in the Python, TypeScript and Go SDKs only and doesn't support Claude Models on Google Cloud (Anthropic managed).